The IT lead at an architecture firm wants only the estimating team to have Claude query a supplier's pricing API. Added from Claude Tag's **Claude's connectors** tab, a custom connector (a connection to an unlisted HTTP API) for a new host turns on in every workspace and channel.

Claude Tag offers three narrower routes:

* **Some channels:** restrict the connector on its own page.
* **One workspace or channel:** on that place's page, click **Add** under **Claude's access**, select **Connector**, select **Custom connector** under **Connect new** on the **Connectors** tab, and click **Continue**.
* **The places a bundle applies:** open the bundle's page, and under **What's in it** click **Add**, choose **Connector**, and select **Custom connector**.

With a single estimating channel, the second route fits.